**Most examples I see of Claude's message thread helper are Python or TypeScript. Is it a cut-down version in Java or Go, and does it do anything besides send?**

It isn't cut down. The helper for message threads (the beta Messages API feature that briefly keeps a conversation server-side so later requests send only new messages) behaves the same in C#, Go, Java, PHP and Ruby as in Python and TypeScript.

Besides sending a turn, it supports streaming a turn, `append`, `update`, `fork`, `params`, a tool runner on the thread, and structured output.

The minimum releases are Python `anthropic` 2.2.0, TypeScript `@anthropic-ai/sdk` 1.2.0, Go v2.2.0, Java 3.2.0, C# `Anthropic` 13.2.0, PHP 1.2.0 and Ruby 2.2.0. Rust is the exception: its SDK has the `thread` request parameter but no helper.